Both `web_search` and `web_fetch`, the web tools of the Claude Managed Agents agent toolset, are switched off in Anthropic's Go examples for creating agents. Turning `enabled` to true on one of them is reserved for a job whose description calls for the web. A general-purpose or open-ended agent keeps them off, and the user is told how to switch them on.